`sandbox_egress_restricted` is an error code that the Claude API's Set Workspace Rate Limits endpoint (`POST /v1/organizations/workspaces/{workspace_id}/rate_limits/{rate_limit_id}`) can return. It comes with HTTP status 403, and it appears as the value of `error.details.error_code` in the response body. Besides this code, the endpoint can return the general HTTP errors that any method can return.